**Decision guide: a one-off action or an automation with the Zapier plugin**

The Claude marketplace listing for the Zapier plugin says that it can either run one-off actions or build automations made of triggers and actions. In this vocabulary, an action is an operation that gets performed, and a trigger is an event that sets an automation going. Three questions help in deciding how to use the plugin.

**1. Does the job need to happen once?** A single operation matches what the listing calls a one-off action. The plugin lets a user discover Zapier actions, enable them, and execute them directly from the client, the application in which the user is working.

**2. Should an event start the work?** Work that follows from an event matches the second mode, an automation, which combines triggers with actions.

**3. Is the service among those the listing names?** Eight are given by name as having triggers and actions:

- Facebook Lead Ads
- Typeform
- LinkedIn
- Instagram
- YouTube
- Google Ads
- Telegram
- webhooks

The listing does not spell out which individual triggers or actions exist for each of these eight. A user who plans an automation involving Typeform and Telegram, for example, learns from the listing that both are named, but not which specific operations are available for them.

The plugin's page is claude.com/marketplace/plugins/zapier.